Users of a third-party (3P) Claude Desktop deployment who want to group their Chat conversations can do so whether or not their administrator has left the Cowork tab on. New chats can begin inside a group, and older chats can be moved into one. The feature is called Projects, and version 1.25927.0 added it for these deployments on 2026-08-04.